**I'm budgeting for an agent that uses prompt caching plus `clear_tool_uses_20250919`. What should I model for each clearing event?**

Count a cache write every time content is cleared. Tool result clearing, part of the context editing beta on the Claude API (`context-management-2025-06-27`), invalidates the cached prefix when it removes results, so you pay to write the new prefix. Subsequent requests can then reuse that newly cached prefix. A clearing therefore needs to remove enough tokens to be worth the invalidation. The `clear_at_least` option, which is unset by default, sets a minimum number of tokens to clear each time. In the Python SDK:

```python
context_management={
    "edits": [
        {
            "type": "clear_tool_uses_20250919",
            "clear_at_least": {"type": "input_tokens", "value": 10000},
        }
    ]
}
```